**Groups, Plugin setting, Marketplace default and Skills conditions**

The Groups, Plugin setting, Marketplace default and Skills conditions decide whether organization settings let a plugin join a Bundle in the Claude Tag API (beta, Claude Enterprise only). A request returns `400` with `plugin_not_available` when:

* A group of members has its own installation setting for the plugin.
* An administrator set the plugin to `not_available`.
* The plugin has no organization-wide setting, and an administrator set its marketplace's default to `not_available`.
* Skills are turned off in claude.ai, except for plugins that Anthropic publishes for Claude Tag.

A `not_available` value shown only because nobody chose a setting blocks nothing.